Two tools, `search-cottages` and `send_feedback`, appear under the Tools heading of a Claude marketplace listing for finding holiday cottages in the UK. No other tools are shown there. They belong to Cottages, the plugin at claude.com/marketplace/plugins/cottages that users can add to Claude to look for UK holiday cottages.